To tell a custom tool call that never started from one whose result was lost, a C# client for Claude Managed Agents (beta) needs a record that survives its own exit. That record holds the call ID, saved ahead of execution, and the output, saved ahead of sending. When a reconnect finds a waiting call in the record, the client resends its output or reports an unknown outcome as an error result, which it builds like this:

```csharp
new BetaManagedAgentsUserCustomToolResultEventParams
{
    CustomToolUseID = call.ID,
    Content = [new BetaManagedAgentsTextBlock { Text = "The outcome is unknown." }],
    IsError = true,
}
```